**Ran my open-ended questions through Claude and have all the outputs. Code can't score them. What's the last step for human grading?**

A person compares each output with its golden answer, which for open-ended questions is a set of instructions on what to look for. The Claude Cookbook recipe "Building evals" (March 3, 2024) gives two ways to finish. You can evaluate the outputs against the golden answers yourself, or you can write the outputs and golden answers to a CSV file and hand it to another human grader.

Grading is a cost that returns every time the eval is re-run, and the recipe describes human grading as slow and expensive. For evals with dozens, hundreds or thousands of questions, it goes on to have Claude do the grading with a grader prompt.